When an agent wants to check or adjust a contact's property search alerts, Claude can show the alerts, switch them on or off, edit them or remove them. For a new alert, the agent can get a link to set one up in BoldTrail. Searching property listings is a separate matter and is not offered. The BoldTrail plugin for Claude supplies these alert functions.